**Hostname or IP address for a Git server on a private address?**

Two teammates gave me opposite advice for self-hosted Claude Managed Agents. One says use the name, the other says use the IP.

**Answer:** Each is right for a different case, and the deciding question is who controls the hostname's DNS records.

- **You control them:** keep the hostname in `git.allowed_hostnames`, the list of permitted Git hosts, and also add it to `git.private_hostnames`. Leave the port off that second entry.
- **Someone else controls them:** put the host's IP address in `git.allowed_hostnames` instead of the name, and use that IP address in the repository URLs you attach to sessions.

After editing the settings file either way, apply the change.